Checking on service backups, going over billing costs and looking at ClickPipe configurations can all be handled by asking Claude in natural conversation. For ClickHouse Cloud users, the tool that provides these abilities is the ClickHouse plugin for Claude Code. Its marketplace listing uses a different verb for each: backups are monitored, costs are reviewed and ClickPipe configurations are inspected.